Priya maintains a Model Context Protocol (MCP) client library and has been asked to write conformance tests. She found an accepted proposal about retiring three protocol features and plans to copy her test requirements straight from its text.

The proposal is SEP-2577, "Deprecate Roots, Sampling, and Logging", a Standards Track MCP proposal that Kurtis Van Gent created on 2026-04-14. Its status is Final. A Final proposal like this one is preserved as a historical record of the design as it was accepted, and protocol changes made after finalization do not appear in it.

Priya can read SEP-2577 to learn why Roots, Sampling and Logging were deprecated. For the requirements her tests enforce, she should use the current MCP specification and its changelog, which are authoritative.